# Reference card: which Claude Managed Agents call owns which setting

Claude Managed Agents (beta) has two core objects. The **Agent** is a persisted configuration, and a **Session** is a run that always references an agent created earlier. Four calls cover creating and changing them.

| Call | How often | What it handles |
|---|---|---|
| `POST /v1/agents` (`agents.create()`) | Once | `model`, `system`, `tools`, `mcp_servers`, `skills` |
| `POST /v1/sessions` (`sessions.create()`) | Every run | The `agent` reference to an existing agent |
| `POST /v1/agents/{id}` | When the agent's behavior should change | Updates the existing agent and bumps its version |
| `sessions.update()` | When one running session should change | `tools` or `mcp_servers` for that session alone |

**Misplaced fields.** `model`, `system` and `tools` are not top-level fields of `sessions.create()`. They belong on the agent. A session that needs its own values gets them by overriding the agent configuration for that session.

**Reach of each update.** After `POST /v1/agents/{id}` changes an agent, new sessions receive the latest version unless they pin one with `{type: "agent", id, version}`, and running sessions keep the version they started with. By contrast, `sessions.update()` affects one live session and leaves the agent object as it was.

**Exception for file-managed agents.** The third row does not apply to an agent synced from a version-controlled file with the `ant apply` CLI command. Change that agent by editing the file and running `ant apply` again. If the agent is updated outside the files, the next `ant apply` refuses to run.